A public defender in Brooklyn meets a client who wants to know what a charge could mean in practice. At a nonprofit across town, a caseworker holds a folder of a client's immigration forms and needs to spot deadlines and gaps. The Claude for Legal gallery has an artifact, an interactive tool in Claude, for each. Criminal Charge Reality Check, built by Zealous, takes a criminal charge and shows the defense team the sentencing range, public data on how such cases usually end, and standard playbooks for release. It covers New York only. Immigration Papers Reader, built by Mobile Pathways, turns a client's immigration paperwork into a plain-language first read of key dates and missing documents.